**Thinking and Claude 3.7 in the Java SDK**

Thinking support came to Anthropic's Java library on February 24, 2025, in the same change that introduced the Claude 3.7 model. The Anthropic Java SDK (anthropic-sdk-java) release containing both was 0.4.0. Adaptive thinking was a later addition, which shipped with Claude Opus 4.6 in version 2.13.0 on February 5, 2026.